**monday: An AI Workspace Built on Claude**

monday appears in the Claude Marketplace on claude.com under the label "AI Workspace", marked "Powered by Claude". Its listing summarizes the product in one line: "Plan, run, and deliver every team’s work, with AI and agents that drive business results." An agent, in this setting, is an AI worker that is given tasks and carries them out within a team's work.

The listing names five kinds of teams as users across the enterprise: the PMO (project management office), IT, marketing, finance and operations. It calls monday "the AI workspace for getting the big things done."

Claude's role concerns the agents. The listing says that, with Claude models, monday's agents work right where the customer's work lives. It draws a consequence from that placement: the agents already know the customer's projects, who owns them and when the deadlines fall. No particular Claude model version is named.

Two further claims describe what the AI draws on and who governs it. First, the listing states that everything runs on the customer's own material, which it enumerates as docs, boards, meetings and data. Second, it places three decisions with the customer: what AI can access, what AI can sign off on and what AI can spend. Taken together, the listing's description pairs agents that have working context about projects, owners and deadlines with limits that the customer sets.